Missing-package errors appear the moment a developer pastes Anthropic's example for listing available Amazon Bedrock models into a TypeScript translation service. Calls to Claude through `@anthropic-ai/bedrock-sdk` were running fine, so she suspects a broken install.

A second dependency is the likelier gap. The model-listing example needs AWS's own Bedrock client in addition to the Anthropic SDK. In TypeScript the fix is:

```bash
npm install @aws-sdk/client-bedrock
```

The same requirement holds in four other languages that call Claude on Bedrock's `bedrock-runtime` endpoint:

- C#: `dotnet add package AWSSDK.Bedrock`
- Go: `go get github.com/aws/aws-sdk-go-v2/service/bedrock`
- Java: add `software.amazon.awssdk:bedrock` to the build
- Ruby: add `gem "aws-sdk-bedrock"` to the `Gemfile`

Ruby developers should watch the name: `aws-sdk-bedrock` is a separate gem from `aws-sdk-bedrockruntime`, which is part of the basic Ruby install for Bedrock.